The self-hosted sandbox in `managed_agents/mongodb_on_cma/self_hosted_sandbox/` of the anthropics/claude-cookbooks repository is the Docker image behind Path B of the MongoDB Atlas cookbook for Claude Managed Agents. It bundles `python3` and `pymongo`, the Python driver for MongoDB, which lets the agent query a database from its `bash` tool. The image sits beside the cookbook because that notebook depends on it. General-purpose self-hosted sandbox demos, covering Docker and five cloud providers, live elsewhere: in the claude-quickstarts repository under `managed-agents/self-hosted-sandboxes`.